**Q: Claude Science says my organization doesn't allow API keys for plugins. Can I flip that on in my own settings?**

That control sits with an Owner of your organization. Ask an Owner to open **Organization settings > Capabilities** (claude.ai/admin-settings/capabilities) and turn on the toggle named **API keys for plugins**.

In Claude Science (beta), API keys are saved for sites listed in **Settings > Capabilities > Credentials**, either on that page or on the card under Claude's reply. While you wait for the Owner, don't work around the restriction by putting the key in a message, since keys should stay out of the chat. If the service has a connector, that's the preferred route, because it doesn't put a key where code can read it.